**Claude Tag's Slack workspace list**

The Claude API has a beta endpoint, List Slack Workspaces, that reports which Slack workspaces an organization owns and has set up for Claude Tag. It is called with `GET /v1/organizations/claude_tag/slack_workspaces`, and the results are ordered by `created_at` with the newest first. The endpoint accepts two optional headers, `anthropic-version` and `anthropic-beta`.

```bash
curl https://api.anthropic.com/v1/organizations/claude_tag/slack_workspaces \
    -H 'anthropic-version: 2026-10-21' \
    -H 'anthropic-beta: experimental-claude-tag-2026-10-21' \
    -H "Authorization: Bearer $ANTHROPIC_API_KEY"
```

A response has two top-level members. The first, `data`, is an array of `BetaClaudeTagSlackWorkspace` objects. The second, `next_page`, is the cursor for the following page. Each workspace object has seven fields:

- `type` is always `"slack_workspace"`.
- `id` is the workspace's identifier in Claude Tag.
- `created_at` and `updated_at` are date-time strings.
- `settings` holds the setting values.
- `slack` holds Slack's own identifier for the workspace.
- `sources` names the settings level that each value comes from.

Two identifiers therefore sit in every object, and their prefixes tell them apart. The `id` field begins with `slws_`. The nested `slack.workspace_id` field is the one Slack assigns, and it begins with `T`, as in `T0123ABCD`.

Being set up is the condition for appearing here. Connecting a Slack Enterprise Grid to the organization does not satisfy it alone: a workspace belonging to a connected Grid returns 404 until that particular workspace has been set up.